**The stripping trigger on Claude Haiku 4.5**

The stripping trigger is the kind of user message that makes Claude Haiku 4.5 discard thinking blocks from earlier in a Claude API conversation. By default, a user message that isn't a tool result triggers it, and a new plain-text message such as "And tomorrow?" is the typical case. A user message carrying a `tool_result`, the block that returns a tool's output, leaves the thinking in place. Claude Sonnet 4.5, Claude Opus 4.1, Claude Opus 4 and Claude Sonnet 4 follow the same rule on platforms that still serve them.